A database administrator has a file listing members who hold insurance from another payer, and her first instinct is to give it a table of its own. The LOAD-CLAIMS.md guide of the fraud-detection skill in Anthropic's anthropics/healthcare repository tells Claude to handle it differently. Known other coverage from the payer's COB/TPL file (coordination of benefits and third-party liability) is ingested as additional rows in the `enrollment` table, each carrying the other payer's `program`. The guide says: "do not create a `cob` table." The reason is that detector D21 scans `enrollment` for a second span with the same `bene_id`, overlapping dates and a different `program`, and that span is the other-coverage record. For a Medicaid payer, a member's Medicare coverage becomes a `medicare` row beside the existing `medicaid` row.